Nine design parameters, three legal failure modes and a trust-surface check make up the Legal Skill Design Framework, the standard that community skills are scored against in Anthropic's Claude for Legal. The scoring happens before installation, applies to every skill, and ends in rejection for any skill that fails. `/legal-builder-hub:skills-qa` performs it, and the hub runs it when someone tests a community skill in their environment with `/legal-builder-hub:skill-installer`.